**Writing an onboarding note: what does our org-level state file describe?** *I maintain the Terraform that manages our Anthropic organization and want to tell new hires accurately what's in there.*

For organization resources, the Anthropic Terraform provider records these in state:

- how your workspaces and service accounts are laid out
- federation issuers and federation rules
- identifiers of your encryption keys
- endpoint URLs and header names of your OpenTelemetry destinations

Members' names, emails and roles join the list if the configuration uses the `anthropic_organization_user` or `anthropic_organization_users` data source.

None of this is a secret. Your note should still say that it's stored in plain text and that it shows which people and service accounts can act in the organization.